**Where's my Anthropic organization ID? Need it for GitHub Actions federation.**

It's on the Organization page of the Claude Console, at `platform.claude.com/settings/organization`. The ID is one of the prerequisites for Workload Identity Federation (WIF), which lets a GitHub Actions workflow exchange its GitHub-signed identity token for a short-lived Anthropic access token.

Once you have it, set it on the job alongside the other federation environment variables, replacing the placeholders with your own values:

```yaml
env:
  ANTHROPIC_FEDERATION_RULE_ID: fdrl_...
  ANTHROPIC_ORGANIZATION_ID: 00000000-0000-0000-0000-000000000000
  ANTHROPIC_SERVICE_ACCOUNT_ID: svac_...
  ANTHROPIC_WORKSPACE_ID: wrkspc_...  # required when the rule covers multiple workspaces
  ANTHROPIC_IDENTITY_TOKEN_FILE: /tmp/gha-jwt
```

A Python SDK client created without credentials, `anthropic.Anthropic()`, reads these variables from the job environment.